A ferry operator's timetable agents are watched by a day engineer and a night engineer. The developer's first plan is a forwarding rule that copies each warning from one inbox to the other.

No forwarding is needed with a self-hosted Claude Managed Agents server. `mail.recipients` (`CMA_MAIL__RECIPIENTS`) is a list, and each risk detection alert is delivered to every address on it:

```yaml
mail:
  host: smtp.example.com
  from: cma-server@example.com
  recipients:
    - day-shift@example.com
    - night-shift@example.com
```

Both engineers get all alerts, and each sees the other's address on the email. Entries are plain addresses, so `Night Shift <night-shift@example.com>` isn't allowed because of its display name.

The list is one of three required email settings and has no default. If it's missing while any `mail` setting other than the password is set, the server doesn't start.